Swapping models is the only idea on the whiteboard when a museum's audio-guide team meets about slow answers to visitor questions. Their app runs a short loop of Claude API calls for each question.

There are five ways to shorten a task built on the Claude API:

1. Fewer calls.
2. A shorter time to first token, the wait before a response starts.
3. Fewer output tokens. Thinking counts, whether or not it is displayed.
4. Faster output, meaning more tokens per second.
5. Less time outside the model, such as tool execution, the network or queues.

Each targets a piece of the approximate equation task time = calls × time to first token + output tokens ÷ output speed + everything else. The team can sort ideas under these headings and begin with the largest piece. A change counts as a win only once a measurement shows the wait fell and an eval shows quality held.